**Denying a connector and preventing new requests for it**

An administrator who wants members to be unable to ask for a directory connector again needs a Connector Request Block on it. The block can be set in the same call that denies the waiting members, by sending the body parameter `block` as `true` to Deny Connector Request (`POST /v1/organizations/connector_requests/{directory_connector_id}/deny`). Leaving the optional boolean out means `false`, and the call then sets no block. This beta Connectors API endpoint needs `anthropic-beta: ce-connectors-2026-09-16` and works for Claude Enterprise organizations, but not for Claude Platform (Claude Console) organizations or those with HIPAA readiness enabled.